The `k12-lesson-plan-creation` skill's `rendering/claude-artifact.md`, in Anthropic's anthropics/k12-teacher-skills repository, tells Claude to turn each lesson document into either a Claude Doc or Design pages, going by "what the document needs, not what it's called." A Claude Doc suits notes, a prep sheet or a plan an adult reads, where exact format and style don't matter to the reader. Design pages, laid out on a Design canvas, are chosen as soon as element placement, spacing, font size or blank space matter, or the document must print exactly as laid out.